**Troubleshooting: the Managed Agents event stream stops early (Rust SDK, beta)**

*Symptom.* Your program reads a Claude Managed Agents session with `stream.try_next()`. The loop exits, or the call returns an error, and the agent's work looks incomplete.

*Cause.* The session's event stream is able to close, and `try_next()` is able to fail, before the agent's turn is over. A finished stream and a finished turn are separate things.

*Why reopening alone falls short.* A stream delivers only the events that come after it was opened. Whatever the session emitted between the drop and the new connection never arrives on the new stream. Those events have to come from the session's event history, which the SDK reads through `events.list(&session.id).auto_pager()`.

*Fix.* Reconnect in three steps, where `events` is the session events resource:

1. Open the stream again.
2. Read the history.
3. Skip every event whose ID you have already handled.

```rust
let events = client.beta().sessions().events();

// Step 1: open a new stream
let mut stream = events.stream(&session.id).await?;
// Step 2: the session's event history
let history = events.list(&session.id).auto_pager();
// Step 3: handle events from both, skipping IDs already handled
```

The third step needs a record of handled event IDs that survives the reconnect, so keep one from the start of the first stream. History covers events that your loop processed before the drop. Without the ID check, the client would print the same messages again and could run a custom tool a second time.